Before a volunteer adds anything new to the tools of a neighborhood cycling club, the club secretary, Dev, likes to know who is behind it. A member has suggested managing the club's ride announcements from Claude, and Dev asks whether anyone has checked who the developer is.

The Tinysend plugin's listing on the Claude marketplace answers this in its "Developer tier" field, which shows Verified. The listing explains the label in one sentence: "Verified plugins come from developers whose identity Anthropic has verified." So the check was made by Anthropic, and it concerns the identity of the developer. For Tinysend, a plugin to write, send and follow tinysend newsletters, the listing gives the maker as system operator.

Dev can confirm both details himself by reading the "Developer tier" and "Made by" lines on the listing.